Whether team members can keep using Claude after the whole team's allowance is spent comes down to one condition: usage credits. With credits turned on, members carry on using those credits; without them, the only option is waiting for the reset. This rule applies on a Claude Team plan when a member sees "You've reached your team's shared daily usage limit" or the weekly version, which signal the plan's shared team limit.